# Worked example: one Claude Desktop profile across the late-2026 dates

An organization has two device profiles. Profile A sets `coworkTabEnabled` to `false`, sets `sessionRetentionHold` (which keeps idle sessions from retention deletion) and leaves `desktopHome` unset. Profile B holds only `organizationPluginsUrl`, a setting past its deprecation date. Devices run v4.16336.0 (2026-11-03).

**On updating.** Profile B stops having any effect, because v4.16336.0 began ignoring settings past their deprecation date instead of raising a configuration error. Before, such a profile locked local settings and set aside a served configuration. Where the Enterprise Admin Console delivers the configuration, it applies again, and its retention periods permanently delete idle sessions.

**November 10, 2026, 12:00 PM PT (20:00 UTC).** At launches after this time, the unset `desktopHome` reads as `standard`, a breaking change from v4.4212.0 (2026-10-29). Profile A devices open Unified Claude with Cowork on despite the `false` value, whereas version 4.29 did so only where Cowork was on. Under `standard`, `chatTabEnabled` and `chatAdvancedFileAnalysisEnabled` do nothing.

**November 17, 2026.** Users start seeing an in-app warning, since `coworkTabEnabled` is still set. Release v4.16336.0 deprecated it, `chatTabEnabled` and `chatAdvancedFileAnalysisEnabled` in favor of `desktopHome` and removed them from the policy templates.

**December 17, 2026, 12:00 PM PT.** Release v4.16336.0 and later ignore those three keys, and earlier releases keep reading them. The same releases also ignore the deprecated `sessionRetentionHold`, and retention periods permanently delete the idle sessions that it kept, with no in-app warning. Rebuilding Profile A from the new templates drops that key earlier, since it left the templates and the configuration reference.